**Q: Some data from my MCP server contains resource links. I've been counting on the Anthropic SDK's conversion helpers to follow those links for me. Safe assumption?**

It isn't. A resource link is one of the Model Context Protocol (MCP) values that can make the client-side MCP helpers fail during conversion to Claude API types. Resolve each link with your MCP client first, and only then pass the result to the helper.

If a link gets through, the Python SDK's failure is `UnsupportedMCPValueError`. Java and C# throw `AnthropicInvalidDataException`, and Go returns `UnsupportedValueError` as an error rather than throwing. Unsupported content types and MIME types produce the same failure, so check those too if conversion still fails once the links are resolved.